**Check where the app is hosted before multiplying by price**

Two teams run similar evals, one calling Claude first-party and the other reaching it through Vertex. They cannot share a price table. The first team uses first-party Claude per-token prices. The second needs the prices of its own provider, as would a team on Bedrock or any other provider. That provider-specific price list is the rate card, and it is what the eval's dollar estimate is built from.